An IT coordinator at a furniture shop is moving the store's long-standing phone line from its old provider to a new one. The line was found eligible for the move, but it still has not switched over, and she needs to work out where things stand.

Bringing an existing number in from another carrier is called inbound number porting, and the Telnyx AI plugin in the Claude marketplace includes a skill for it: `telnyx-porting-in`. The skill is an offline Telnyx diagnostic. The scenario it covers appears in the plugin's listing as: "A portable number has not moved to the new carrier."

Her situation has both parts of that description, since the number is portable and the move has not happened. She adds Telnyx AI using "Add to Claude" on its listing and uses `telnyx-porting-in` to troubleshoot the stalled move.